`SecurityPostureRetrieveResponse` is the object returned by the Claude Compliance API's security posture endpoint, `GET /v1/compliance/organizations/{organization_id}/security_posture`. It describes an organization's security controls and their results at one moment. The object has five fields:

- `type`, which is always `"security_posture"`
- `comments_status`
- `controls`
- `evaluated_at`
- `organization_id`

The `type` field has one fixed value, `security_posture`, in every response.